An instructor preparing a live notebook demo wants students to see each magnified crop at the moment it is handed to Claude. Her workaround is to call the cropping function a second time just for display, which doubles the image work.

The Anthropic Python SDK's beta tool runner, created with `client.beta.messages.tool_runner` to execute Claude's tool calls in a loop, offers a direct look. Calling `runner.generate_tool_call_response()` returns the tool_result message that the runner sends next. The runner caches this response and reuses it internally, so peeking does not re-run the tool. The Claude Cookbook zoom-tool notebook calls it only when a message contains tool calls:

```python
for message in runner:
    called = [block for block in message.content if block.type == "tool_use"]
    if called:
        peek = runner.generate_tool_call_response()
        for tool_result in peek["content"] if peek else []:
            if isinstance(tool_result["content"], list):
                show_tool_result(tool_result["content"], show_text=False)
```

`show_tool_result` is the notebook's display helper. The `isinstance` check skips errored calls, whose content is a plain string.